Sample redlines (marked-up contract edits) and completed review comments are optional context when setting up a contract review Project in Claude. They are not part of the required minimum, which is a playbook, a standard template and any flagged-term lists. When a team does supply examples of finished reviews, they help Claude learn how the team phrases its comments and how it calibrates severity.